**Q: We already signed a BAA with Anthropic for the Claude API in mid-2025, so the HIPAA-ready Enterprise plan is covered too, correct?**

No. The date that matters is December 2, 2025. A Business Associate Agreement (BAA) signed for Claude API usage before that date covers API usage only and does not extend to the HIPAA-ready Claude Enterprise plan. Since yours dates from mid-2025, you'll need to sign a new BAA with your Anthropic account team to add Enterprise plan access. BAAs signed after December 2, 2025 work differently: a single agreement can cover both API usage and the Enterprise plan.